The `sample-document` in the Allotrope Simple Model (ASM) holds metadata about the biological or chemical sample being analyzed. The Field Classification Guide, part of the instrument-data-to-allotrope skill in Anthropic's bio-research plugin, sends a value there if it identifies or describes what was measured, not how. Its fields are `sample-identifier` (sample ID), `written-name` (sample name), `sample-role-type` (for example "unknown sample role" or "control sample role"), `batch-identifier`, `description` and `location-identifier` (well position).